Two bugs shipped in the same release of a travel-itinerary builder that calls Claude on Amazon Bedrock for tour operators. One sent an operator's requests with another operator's identity, and it was caught within minutes because calls failed. The other dropped the project from nightly batch calls, and every call succeeded.

Both outcomes match how Enterprise Frontier Safeguards (EFS) handles requests. EFS keeps retained prompts and responses in customer-controlled storage, and each end customer has a Bedrock project linked to a user profile that identifies them to Anthropic. Every EFS request must go to the `bedrock-runtime` endpoint in the project's Region and name both the project and its linked profile. A missing or different profile produces a 400 error. A request that names no project can be served without EFS and with no error, so the team adds its own check that the project ID is present before sending.